# Keeping browser sign-in and telemetry working behind a header-checking proxy

Browser sign-in to a Claude apps gateway and telemetry export both depend on the proxy ahead of the gateway letting certain paths through with no token header. For the browser, those paths are `/device`, `/device/deny`, and `/oauth/callback`. For telemetry, they are `/v1/metrics`, `/v1/logs`, and `/v1/traces`. Configure these six exceptions whenever the proxy requires the header generated through Claude Code's `customHeadersHelper` setting, which is available from v2.1.341.